For months, a library's reference-desk chatbot has relied on a loop that catches declined answers and resends the question to an older model. Now on Claude Sonnet 5.6, the developer would like to delete that loop.

Server-side fallback does the retry for her. She sends the `server-side-fallback-2026-07-01` beta header and adds this to the request:

```json
"fallbacks": "default"
```

A refused request is then retried on the default fallback model for its refusal category, where the category has one. The feature is in beta on the platforms that support it. The fallback model must also accept the request: Claude Sonnet 5, for example, doesn't accept mid-conversation tool changes.

If her platform lacks the feature, the retry can stay in the client, either through the SDK middleware or through her own retry code.